**Q: I see a few ways to measure current Claude API cost per task before optimizing. Which should I try first?**

Take whichever honest number is cheapest to obtain, in this order:

1. **History, free.** Use usage and cost reports with your own task count, or sum the application's logged `usage` objects per task.
2. **A baseline run, paid.** Run the project's eval, or replay a representative sample of real requests if no eval exists. It spends real API money, so the expected cost is stated and approved first.

If that spend is declined, estimate from the code plus any bill figure you can read off the Console. Label the result an estimate and carry on with the optimization.